Amara, an open-source contributor, has sketched new Model Context Protocol (MCP) messages that would let one agent describe itself to another. She has a polished written design but no running code, and she wants to know how the idea could move forward.

The MCP Agents Interest Group handles ideas like hers through prototypes. It develops narrowly scoped proofs of concept where they help settle a specific choice: introduce an Agents Extension, evolve Tasks, or rely on existing MCP primitives. Any proposed agent protocol surface, meaning new parts of the protocol for agents, is evaluated through prototypes and implementation feedback before being advanced. A written design alone therefore does not complete that step. Amara's practical move is a small prototype aimed at that three-way choice, which she can raise at the group's weekly Working Session, where proposal review is one of the purposes.